The Python code below verifies a Claude Managed Agents webhook in a Flask handler without the `whsec_` signing secret appearing anywhere in it:

```python
client = anthropic.Anthropic()

# inside the route handler
event = client.beta.webhooks.unwrap(
    request.get_data(as_text=True),
    headers=dict(request.headers),
)
```

This works because the secret is supplied through the process environment. `anthropic.Anthropic()` reads it from there, and the beta `unwrap()` method uses it to check the signature. The variable to set is `ANTHROPIC_WEBHOOK_SIGNING_KEY`.